**Which vault, which key, which tenant**

Which vault holds the key, what is the key called, and which tenant does the vault belong to? An administrator registering an Azure Key Vault key as a customer-managed encryption key (CMEK) on Claude Platform answers each question with one field. The answers go in `vault_uri`, `key_name`, and `tenant_id`:

```python
provider_config = {
    "type": "azure",
    "vault_uri": "https://<your-vault-name>.vault.azure.net/",
    "key_name": "<your-key-name>",
    "tenant_id": "<your-tenant-id>",
}
```

This dictionary is the `provider_config` argument of `client.organization.external_keys.create`, the Python SDK method for the Admin API's create step.